Suppose a Claude API request should consult its advisor model no more than twice. In the beta advisor tool, the advisor is the higher-intelligence model that the faster executor model turns to for planning, and the number of consultations per request can be given a ceiling. The developer sets that ceiling on the tool definition through the optional `max_uses` field:

```json
{"type": "advisor_20260301", "name": "advisor", "model": "claude-opus-5-5", "max_uses": 2}
```